**Q: If I attach a Google Cloud project to the wrong Anthropic organization during EFS setup, can I just remove it and retry?**

You can't unlink a project yourself, so check which Anthropic organization you're signed in to on the Verification Portal before linking anything. For a platform offering Enterprise Frontier Safeguards (EFS, in beta) to its customers on Claude models on Google Cloud (Google managed), linking goes like this:

1. At portal.anthropic.com, open **Linked accounts** and click **Link account**.
2. Select **Google Cloud** and enter the project ID.
3. Run the gcloud commands that the portal displays, then click **I've granted access**.
4. Select **Customer use** and click **Verify**.

Repeat the sequence for each project you'll use.